"Claude says the workbook is finished, but my project folder is empty," a data science intern tells his mentor. He has searched his laptop for the spreadsheet without finding it.

Nothing has gone wrong. When a beta Claude Skill such as `xlsx` (Anthropic's Excel skill) produces a file, that file is created in Claude's code execution environment, and it reaches the local machine only through a download. According to the Claude Cookbook tutorial "Introduction to Claude Skills" (October 14, 2025), the application takes two further steps. It first extracts the `file_id`, the identifier of the created file, from the response. It then downloads the file using the Files API.

The intern should also confirm that his Python `client.beta.messages.create` request lists `files-api-2025-04-14` in `betas`, because the tutorial marks that beta as required for downloading files.